A support bot built on the Claude Messages API may open every call with the same tools, instructions, reference text and sample answers, while only the customer's question differs. To make that repeated material cacheable, it goes at the beginning of the prompt, ahead of anything that changes. The developer then flags the point where the reusable stretch stops. That flag is the `cache_control` parameter of Claude prompt caching, written as `"cache_control": { "type": "ephemeral" }` on the closing block of the static content.